A startup's finance lead is pricing a funding round against listed rivals. Two rivals lose money at the operating level, one trades at an enormous price relative to its earnings, and another reports a margin that looks strange for the sector.

Each case matches a valuation red flag in the comps-analysis skill, which lives in Anthropic's financial-services GitHub repository and teaches Claude to build comparable company analyses. The first flag is valuing companies with negative EBITDA (earnings before interest, taxes, depreciation and amortization) on EBITDA multiples; the skill says to use revenue multiples instead. The second is a P/E (price-to-earnings) ratio above 100x without a hypergrowth story. The third is margins that don't make sense for the industry.

If the two loss-making rivals have negative EBITDA, he values them on a revenue multiple such as EV/Revenue. The expensive rival is flagged if it exceeds 100x with no hypergrowth story.